`waypoints/protocol_complete.md` is the one new file that Step 5 (Concatenate Final Protocol) of the clinical-trial-protocol skill creates. The skill lives in the anthropics/healthcare GitHub repository and generates draft clinical trial protocols for devices or drugs. This file contains the complete protocol, with all 12 sections from "Statement of Compliance" through "References," and it runs to about 5,000-15,000 lines. The other files that Step 5 touches already exist and are either updated or left as they are.